An operator who wants an alert whenever a Claude Managed Agents session pauses because it used up its budget can get one by webhook (beta). The alert does not repeat while the budget value stays the same. Setting a different value re-arms it, and reaching that new value can trigger another delivery. The event type to subscribe to is `session.budget_reached`.